**Letting only certain teams sign in to a Claude apps gateway**

When access to a Claude apps gateway should be limited to particular identity provider groups, list those groups under `oidc.allowed_groups` in `gateway.yaml`; the setting is optional. Three conditions decide whether a developer gets in. The provider has to emit groups in the first place. The group name has to equal a listed entry character for character, including case. And someone whose membership comes through a nested group needs that nested group listed by its own name, unless the provider is set up to send flattened membership.